Hana is writing a Claude Code extension that inspects the attachments on a prompt she submits. She saved an attachment's identifier in a variable and tried to fetch the attachment later from different code. Claude Code answered:

```
no prompt.submit in flight carries an attachment under that id
```

Her extension is a Claude Code mod, and the call she used is `$.prompt.media`. That call has to be made inside the `prompt.submit` hook whose `e.attachments` lists the `id` being passed. An `id` used outside that hook, or in a `prompt.submit` hook that doesn't list it, produces this error. Hana moves the `$.prompt.media` call into her `prompt.submit` hook and passes an `id` taken from that hook's own `e.attachments`. For the call's exact shape, she looks up `$.prompt.media` in the types for her build.